**Q: Before generating anything, how do I check from the terminal what a Sora 2 clip costs in QuickDesign and which frame shapes it supports?**

Two QuickDesign CLI commands cover this, both given in the QuickDesign skill in the anthropics/claude-plugins-community repository:

```bash
quickdesign cost sora2-i2v -d 8
quickdesign video models | jq '.data[] | select(.slug=="sora2-i2v")'
```

The first returns the live cost of an 8-second clip from Sora 2 Image-to-Video, whose slug is `sora2-i2v`. The second lists QuickDesign's video models and uses `jq` to keep only the entry whose slug matches. That entry comes from the model registry, which is where the aspect ratios and resolutions for Sora 2 are listed; the skill points to the registry for those values instead of writing them out.